After a French-speaking developer at a travel agency gave a tool parameter the friendly header label "Région", clients stopped accepting the tool. Renaming it "My Region" did not help.

Both names break the rules for `x-mcp-header`, the Model Context Protocol (MCP) annotation that exposes a tool parameter as an `Mcp-Param-{Name}` header over Streamable HTTP. Under SEP-2243 (created 2026-02-04, Final), a client MUST reject a tool definition with any of these values:

```
"x-mcp-header": ""                 (empty)
"x-mcp-header": "My Region"        (space)
"x-mcp-header": "Region:Primary"   (colon)
"x-mcp-header": "Région"           (non-ASCII)
"x-mcp-header": "Region\t1"        (control character)
```

The clients are behaving correctly. A plain name such as `"x-mcp-header": "Region"` avoids all five problems and yields the header `Mcp-Param-Region`. Because SEP-2243 is a historical record of the design, the current MCP specification should be checked for authoritative requirements.